**Checking whether Claude Code can reach the API**

Whether the API is reachable from Claude Code can be checked from the command line as of version 2.1.331. The report takes one of two forms: a reachability result accompanied by the HTTP status or the error, or an explanation of why connectivity wasn't tested. It appears in the API connectivity section of this command's output:

```bash
claude doctor
```